Anthropic's Agent Skills webinar explains how Skills work under the hood, covering their technical architecture from Claude's VM environment through skill loading and execution patterns. Alongside that material, it includes live demonstrations of pre-built skills and custom skills in action. The demos include document creation and custom workflow automation.